**Reusing an older project among your linked EFS projects**

Imagine a platform that linked two Google Cloud projects for Enterprise Frontier Safeguards (EFS, beta): one brand new and one created earlier. The new project needs no attention here. The older one does, because a setting turned on in the past could let Anthropic retain that project's requests somewhere other than the platform's bucket. The settings to inspect are Google's data retention and data sharing for Claude models, and the required state is off for both, across all linked projects. Participants in the Cyber Verification Program talk to their account team before touching either one.